**Design note: improving a support ticket router through its prompt**

*Problem.* A team uses Claude to send incoming support tickets to the right queue. Ordinary tickets are routed well, but unusual ones are misrouted, and the output sometimes reflects a misreading of the instructions.

*Basis.* The three decisions below draw on reference answers in the evaluation set of the Claude Cookbook guide on retrieval augmented generation. That guide dates from July 2, 2024, and its statements about model behavior were written for Claude 3-era models.

*Decision 1: adapt through context.* The team will describe its products and queues in the prompt. Prompt engineering, the practice of shaping a model's behavior through what it is given to read, has a key advantage here: supplying domain-specific context adapts the model without retraining it.

*Decision 2: add examples.* Sample tickets with their correct destinations will accompany the written rules. For Claude 3-era models, examples in a prompt reduce misinterpretation of instructions and lead to more accurate outputs.

*Decision 3: make some examples edge cases.* An edge case is a ticket that does not fit the common patterns. Showing Claude 3-era models how such tickets should be handled can improve their routing performance. In the guide's recorded run, a Claude 3 Haiku answer that was judged correct named four kinds: implicit requests, emotional prioritization, intent versus routing, and issue prioritization.